**Why a free Anthropic account alone can't submit a CVP application**

Creating an Anthropic account costs nothing and asks for no billing details, but a cloud user who stops there can't yet apply. One of two actions unlocks the application: linking a cloud account or buying Claude Console credits. This matters to teams on Microsoft Foundry, Google Cloud Agent Platform, Claude Platform on Google Cloud, or Claude Platform on AWS, and to Amazon Bedrock users holding a data retention exemption that covers the program. All of them follow the cloud account path to the Cyber Verification Program (CVP).